**Troubleshooting: `ant` ignored the piped request body**

*Symptom.* A script runs `python3 gen.py | ant beta:agents create` with Anthropic's `ant` CLI, which calls the Claude API (here the beta agents resource). It stops with a `Required flag` error although the generator prints every field. On another command fed the same way, the call succeeds but the generated values were never sent.

*Cause.* `ant` looks at stdin a single time and waits no longer than 10 ms. If nothing has arrived within that window, it does not read stdin at all. A command that is still running may not have produced output yet, which affects both `cmd | ant ...` and process substitution, `ant ... < <(cmd)`.

*Why there are two symptoms.* With the body missed, `ant` has only its flags. If a required field is absent, it usually fails with `Required flag`. Otherwise the request goes out without the body and no warning appears, so success is no evidence that the body was delivered.

*Fix.* Make the JSON or YAML body ready before `ant` starts, using a heredoc, `< file`, or a here-string (`<<<`, available in bash and zsh). For generated content, capture it in a variable first:

```sh
body=$(python3 gen.py) && ant beta:agents create <<<"$body"
```

The `&&` matters: if `gen.py` fails, `ant` never runs.